A business developer has just received the details of a promising contact and wonders what she can do without starting over. The last step of the Apollo plugin's enrich-lead skill handles this. After presenting the contact card, Claude asks the user which action to take from four options:

1. Save to Apollo, which creates the person as a contact.
2. Add to a sequence, meaning an Apollo outreach sequence.
3. Find colleagues, which searches for more people at the same company.
4. Find similar people, which searches for people with the same title or seniority at other companies.

The choice belongs to the user. If the business developer wants peers of this contact at different firms, she picks the fourth option, while the third keeps the search inside the contact's own company.